Returning to a client's spokesperson series after months away, a freelance marketer wonders whether the video model behind her old workflow is still offered.

The QuickDesign skill's UGC video pipeline covers this with a pre-flight check, which it says the agent should run for non-trivial requests:

```bash
quickdesign video models | jq '.data[] | select(.slug | contains("r2v") or contains("v2v"))'
```

The command lists the QuickDesign CLI's video models and keeps those whose slug contains `r2v` or `v2v`. If `seedance-2.0-r2v`, the default Seedance 2.0 reference-to-video model, is no longer in the list, the registry has moved on and the agent picks the closest replacement. The rest of the pipeline still applies. Only the syntax details in the model card `../models/seedance-2.0-r2v.md` need adjusting, or a new model card needs to be added.